**Q: New to all this. Once our year-end campaign wraps up, I have to report to the board. Is that something Claude Cowork has been shown helping with?**

It has. The Claude Academy tutorial "Plan a year-end campaign with Claude" ends with that step. After the campaign finishes, the operations lead in the example gets a short board deck, meaning a brief set of slides for her organization's board, from Claude Cowork. The deck is built from the campaign's results. She is the same person who planned the campaign with Claude on five hours a week, at a nonprofit with no marketing staff, so the board report closes out work that Claude helped with from the planning stage.